# Troubleshooting: Claude Code can't reach Claude on Google Cloud's Agent Platform

This entry covers Claude Code on Claude Models on Google Cloud (Google managed), where requests go through your own Google Cloud project on Agent Platform (formerly Vertex AI). Match the symptom, then apply its fix.

**"Could not load the default credentials"**

Claude Code signs in to Google Cloud with Application Default Credentials, a sign-in that is separate from the gcloud CLI's own login. Set them up with this command:

```bash
gcloud auth application-default login
```

**"model not found" (a 404 error)**

Start in Model Garden, the area of the Google Cloud console where every model has its own card, and confirm that the model is enabled. Next, verify that the model is available in the location you specified. If your region is `global`, look under "Supported features" in Model Garden and check that your models support global endpoints.

**A quota issue**

Use the Cloud Console to review your current quotas or to request a quota increase.

**A 429 error**

On a regional endpoint, two models need checking. The primary model must be supported in your region, and so must the small, fast model. Checking only the primary model leaves half of the check undone. Consider moving to the region `global`, which offers better availability.

The 404 and 429 fixes interact. If you switch to `global` to deal with a 429 error, check "Supported features" for global endpoint support, since that is the check for a "model not found" error on `global`.